# Decision Guide: Which Checks Spotify Kept for Its Coding Agent

Closed-loop development gives an agent a task that it may fan out and break down, doing a lot of work without a human in the loop. Boris Cherny, creator of Claude Code at Anthropic, said verification is "the single most important thing" in that setting, and that under-investing in the verification loop is a common mistake among companies. In their Office Hours conversation, Niklas Gustavsson, Spotify's Chief Architect and VP of Engineering, described the choices Spotify made for Honk, its internal coding agent. Three questions organize them.

**Will a person see each pull request (PR)?** When Spotify began automating PRs, it told teams that most of these changes would be auto-merged without their ever seeing them. That decision obliged Spotify to build much better test automation. Agents now use the same verification, and the work continues, because Gustavsson considers it one of the most important aspects of making agents effective and of being comfortable with agents on Spotify's source code.

**Can the agent build on the platforms that the code needs?** Running continuous integration (CI) builds is one of Honk's most important tools. It runs them on both Linux and macOS, and macOS carries particular weight at Spotify because iOS development requires macOS builds.

**Is a second model needed to review the output?** Spotify's answer changed over time. Early iterations of Honk used an LLM judge, a language model that checked whether output matched the intent. By Gustavsson's recollection, it lifted PR success from roughly 20–30% to 80%. Spotify later eliminated it, once the agent harness and the models, going back to Claude 3 or 4, were good enough without it.